# How to work with user profiles in the Anthropic Python SDK (beta)

User profiles are a beta resource, reached through `client.beta.user_profiles` and identified by a `user_profile_id`.

**Create, read and change a profile.** Call `create(**params)` to send POST /v1/user_profiles. Call `retrieve(user_profile_id)` for GET /v1/user_profiles/{user_profile_id}, and `update(user_profile_id, **params)` for POST on that same path. All three give back a `BetaUserProfile`.

**List or remove profiles.** `list(**params)` sends GET /v1/user_profiles and returns a `SyncPageCursor[BetaUserProfile]`. `delete(user_profile_id)` sends DELETE /v1/user_profiles/{user_profile_id} and returns a `BetaDeletedUserProfile`.

**Create a URL for a profile.** There are two kinds, in two different places. An enrollment URL comes from a method on the profile resource, `create_enrollment_url(user_profile_id)`, which posts to /v1/user_profiles/{user_profile_id}/enrollment_url and returns a `BetaUserProfileEnrollmentURL`. An action URL comes from a subresource, `action_urls.create(user_profile_id, **params)`, which posts to /v1/user_profiles/{user_profile_id}/action_urls and returns a `BetaUserProfileActionURL`.

**Read eligibility lists.** These are addressed by `eligibility_list_id`. Use `eligibility_lists.list(**params)` for GET /v1/user_profiles/eligibility_lists, which returns a `SyncPageCursor[BetaEligibilityList]`. Use `eligibility_lists.retrieve(eligibility_list_id)` for GET /v1/user_profiles/eligibility_lists/{eligibility_list_id}, which returns a `BetaEligibilityList`. Use `eligibility_lists.download(eligibility_list_id)` for GET /v1/user_profiles/eligibility_lists/{eligibility_list_id}/content, which returns a `BinaryAPIResponse`.

**Read or change Google data controls.** Under `providers.google.data_controls`, `retrieve(user_profile_id)` issues a GET and `update(user_profile_id, **params)` issues a POST. Both address /v1/user_profiles/{user_profile_id}/providers/google/data_controls, and both return a `BetaGoogleManagedDataControls`.

With `client` as the SDK client and `user_profile_id` already known, several of these calls look like this:

```python
profiles = client.beta.user_profiles

profile = profiles.retrieve(user_profile_id)
enrollment = profiles.create_enrollment_url(user_profile_id)
controls = profiles.providers.google.data_controls.retrieve(user_profile_id)
```